**Same tool loop, same settings, but some responses have a thinking block and some don't. Bug? And how can I tell when thinking really happened?**

That's expected with adaptive thinking on the Claude API, where Claude judges for itself whether reasoning is needed. It makes that judgment anew on each request of the loop. A response may go straight to `tool_use` with no `thinking` block ahead of the call, and the response after your tool result may skip one too. To confirm that Claude thought on a given request, inspect the response content for `thinking` blocks. Write your loop so it handles their absence, and send back any `thinking` and `redacted_thinking` blocks that do arrive, in their original order, when you return the tool result.